**Does Claude still send traffic while the tunnel says Needs certificate?**

*Our MCP tunnel's page in claude.ai (Claude Enterprise) shows "Needs certificate". I took it for a reminder I could handle later, but my MCP server sees nothing when I add the connector.*

It's more than a reminder. For as long as the tunnel's page shows **Needs certificate**, Claude sends that tunnel no requests, which explains the silence at your MCP server. The certificate is the third point to check when adding a connector fails or no tools appear, after the tunnel client's connection and the tunnel's organization. The tunnel needs its certificate before requests flow, so resolve that before moving on to the connector URL's subdomain and path.